Pre-stream failures and error events are the two categories that decide how a Claude API SDK surfaces an error. A pre-stream failure, where the request fails before any stream starts, can be caught by its error code, by its HTTP status, or as a connection failure. An error event is an error that the API sends after a stream has begun, and code recognizes it only by reading its `error.type` or comparing its error code value. Anthropic's examples of both patterns need the latest version of the SDK.